**No compaction for an oversized conversation in earlier releases**

A conversation can outgrow what the server-side check behind Claude Code's auto mode is able to review, and a `gave no verdict` denial then names `(the conversation is too long for the check)`. Earlier releases, when connected directly to the Anthropic API, did not respond to this by compacting the conversation. That limitation concerned direct Anthropic API connections, and it held for Claude Code versions before v2.1.302.